A read-only SQLite view of the store's state is what the analysis delegate queries in the ACME retail demo of anthropics/commerce-agents, through `execute_analysis_query`. Merchant changes, once applied, are written back to the catalog shared with the storefront. Both behaviors live in `api/mock_merchant.py`, whose `MockRetailMerchant` is the example's `MerchantBackend`. The shopper side, a `StorefrontBackend` over the fixtures, is `MockRetail` in `api/mock_retail.py`.